**Individual plans and Team plans compared: how the API credit is sized**

Claude Max, Ultra, and Team subscriptions all come with monthly Claude API credits for building and running your own applications and agents. In every case you claim them by linking a Claude Console organization to the plan, and Claude Platform doesn't need a payment method on file. The amount is worked out differently.

| | Max | Ultra | Team |
| --- | --- | --- | --- |
| Basis | Fixed | Fixed | Per seat |
| Monthly amount | $100 USD | $200 USD | $20 USD per Standard seat, $100 USD per Premium seat |
| Pooling | Not applicable | Not applicable | One balance, capped at $500 USD |

Discounted Team plans (Nonprofit, Scientists) belong in the Team column with identical per-seat amounts.

Because a Team credit depends on seats, the date of the count matters. Each monthly credit, starting with the first, reflects the seats on the plan at the start of that billing month. Three Standard seats and two Premium seats add up to $260 USD; one more Premium seat brings the next month's credit to $360 USD. Six Premium seats would sum to $600 USD, but the cap holds the credit at $500 USD.

Once the credits land, the plans behave alike. Every use of a covered product in the linked organization draws on the same balance, so a Team seat doesn't come with a private allowance. To limit what one project can spend, place it in its own workspace and set a spend limit on that workspace.